Halfway through connecting a records system to Claude, Tomasz, a tenant administrator at a public library system, is prompted to log in to that system. He hesitates, wondering whether his own login will be saved and reused by every librarian.

It will not. The prompt comes from tool discovery, the part of the Claude for Government connector wizard that tries to list the tools on the system's MCP server so he can set policy on them. The credential he supplies is used once, in his browser, for that probe, and it is never stored. How librarians authenticate later is controlled separately, by the **Authentication** choice on the wizard's Server step. Tomasz can sign in for the probe, or add the tools by name on the next step instead.